To see which users, groups, and organization-wide grants are on a particular project, a caller of the Claude Compliance API sends a GET request to that project's collaborators path. The project's ID takes the place of `{project_id}` in the request:

```
GET /v1/compliance/apps/projects/{project_id}/collaborators
```

In the API reference, this operation is called "List project collaborators".